# Lab notebook: first run of a receipt-photo eval

**Goal.** Measure a Claude app that accepts a receipt photo through an HTTP endpoint and stores an expense record. Format: the claude-api skill's eval layout.

**Morning: choosing how to call it.** The deployed endpoint writes a record for each request, and I will send 150 cases. I am hitting the real production endpoint with a test user ID. The request travels the real code path, yet every record is attributed to a test account, so the traffic is isolated and simple to clean up afterward. Mock user IDs would serve the same purpose.

**Midday: showing the photos.** A grade is hard to judge without the receipt in view. Each photo is an input artifact, so it goes on the case's `results.jsonl` row in the `attachments` array:

```json
"attachments": [{"kind":"image","ref":"baseline/inputs/case_41.png","alt":"receipt photo"}]
```

In the full viewer, row-level attachments appear above the first user turn. A PDF invoice would use the same slot with `"kind":"pdf"`. Anything that the app generates follows a different rule and attaches to the trace turn that produced it.

**Afternoon: pilot.** A new runner gets one trial run before metrics are computed: the whole set if that is cheap, a handful of inputs if it is not. I judged 150 cases too costly for a trial and ran four. The console printed a score, which I set aside in order to open the written rows. `model` and the trace file were there, but `usage` was empty because my runner discarded it.

**Next.** Capture `usage`, rerun the four cases, and read the rows again. The full run waits until one row has every field that reporting needs.